**Q: A customer told me they want our Zoom app "rolled out to everybody" and I honestly don't know what to ask them back. What should I pin down before I start?**

Settle two things. This advice comes from the enterprise app deployment guide in the Zoom plugin for Claude, found in Anthropic's `knowledge-work-plugins` repository under `partner-built/zoom-plugin`.

The first is the kind of app. It may be an internal app, meaning one for a single account, or a public app on the Zoom Marketplace.

The second is the install arrangement the customer wants. The guide lists three to ask about:

- An admin pre-approves the app and users then install it.
- The app is installed at the account level.
- Installs are restricted to specific users or groups.

The guide says to clarify both points upfront.